`/security-review` is a generally available command and the productized version of the Anthropic security team's internal review workflow. It looks for places where potential attacker-controllable input enters, scans for suspicious links, and then verifies its findings. According to Deputy CISO Jason Clinton's July 21, 2026 article, the team started with a CLAUDE.md file that instructed the agent to run this command as a final step before opening a pull request (PR):

```
/security-review
```